**Security limits of the Claude Managed Agents Compose stack**

The Compose stack for self-hosted Claude Managed Agents is a development tool and is not meant for production. It serves plain HTTP. By default it publishes port 8400 only on `127.0.0.1`, the loopback address of the Docker host, but some Docker Engine releases before 28.3.3 also let machines on the host's local network reach that port. Agent tools execute in containers on the same host, so run the stack on a machine that holds nothing you need to protect.